**Link profile**, the button an end customer selects in Anthropic's Verification Portal, attaches a platform's Claude Platform user profile to the customer's Anthropic organization. Selecting it grants no approval. The effect is that Anthropic programs (arrangements giving approved organizations more access) for which that organization is approved apply to requests carrying the user profile's ID. Cyber Verification Program access levels are the one exception: the end customer turns them on for each linked user profile, and a level applies only where Anthropic allows it for the platform.